Rewriting a document in Markdown is the task of one prompt in the Python Model Context Protocol (MCP) server used as an example in the Claude Academy course on Claude with Google Cloud's Vertex AI. Two names are involved. Clients request the prompt as "format", the name assigned through `@mcp.prompt`, while the function behind it is called `format_document`.